Because total revenue before any deductions overstates true top-line performance, profitability calculations should begin only after returns, allowances and discounts have been taken off. The figure left over is Net Revenue, which most financial statements label "Net Sales" or simply "Revenue". Subtracting Cost of Revenue, the direct costs of producing the goods or services sold, then gives Gross Profit. This requirement to start from Net Revenue instead of Gross Revenue is set by `formulas.md` in the 3-statement-model skill of Anthropic's model-builder agent plugin (repository anthropics/financial-services).